The Numbers Game – Square plugin for Claude, which books clients' Square sales into QuickBooks Online or Xero, can help an accounting firm get a new Square account ready to book. It does so with one read-only look at the account. That look covers four things: the account's locations, its catalog categories along with 30 days of sales, its payout destinations, and the ledger accounts that are still to be mapped.